Claude's minimum cacheable prompt lengths, the per-model token counts a prompt must reach to be cached, apply wherever a model is available on four platforms: the Claude API, Claude Platform on AWS, Claude Models on Google Cloud (Google managed) and Claude in Microsoft Foundry. Amazon Bedrock (`bedrock-mantle`) is operated by AWS. For its minimums, failure behavior and usage field names, consult the Bedrock prompt caching documentation at https://docs.aws.amazon.com/bedrock/latest/userguide/prompt-caching.html.